A stored copy of a Claude Tag Bundle's repository list needs its names refreshed before you send it in an update to the Claude Tag API (beta, Claude Enterprise only). Read the Bundle's lists again and update your copy from that result. The reason is renaming: a renamed GitHub repository's former name can grant Claude access to a different repository that took the name.